Coaches on a youth football platform want Claude to comment on heat maps that the club's remote statistics tool draws. So far the developer has converted each map into a table of numbers by hand.

The MCP connector, which calls remote Model Context Protocol (MCP) servers from the Messages API, can deliver the picture itself. This beta capability turns on when `mcp-client-2026-11-21` is the only MCP beta header. In Python:

```python
response = client.beta.messages.create(
    model="claude-opus-5-6",
    max_tokens=4096,
    messages=[{"role": "user", "content": "Show Saturday's heat map."}],
    mcp_servers=[{
        "type": "url",
        "url": "https://mcp.example1.com/sse",
        "name": "stats",
        "authorization_token": "YOUR_TOKEN",
    }],
    tools=[{"type": "mcp_toolset", "mcp_server_name": "stats"}],
    betas=["mcp-client-2026-11-21"],
)
```

Claude receives each image and the response includes it, unless the API leaves it out. Only trusted servers should be connected: an image reaches Claude before application code can inspect it, and it can contain text meant to steer Claude.